**Q: Planning next year's roadmap. How do I confirm that Claude Opus 5.5 will still be around, and for how long?**

Check the Model deprecations page in the Claude Platform docs: https://platform.claude.com/docs/en/about-claude/model-deprecations. It gives a model's lifecycle status, which tells you whether the model is still supported, and the retirement commitment that applies to it.

For Claude Opus 5.5 (`claude-opus-5-5`), the status is Active (legacy), and retirement is set for not sooner than September 22, 2027. The model was released on September 22, 2026. You can keep calling it, though Anthropic suggests considering a migration to Claude Opus 5.6, the current Opus model.